`is_error` is the field of a tool result that marks a browser call as failed. A manual loop over the browser toolset, in beta in the Claude Python and TypeScript SDKs, reads it on the result that the toolset returns for each call, then uses it to decide whether to skip the turn's later calls. Python reads it with `get`, where `browser` is the toolset and `call` a `tool_use` block:

```python
result = browser.tool_result(call)
failed = bool(result.get("is_error"))
```

TypeScript awaits `browser.toolResult(call)` and tests `result.is_error === true`.